**Walkthrough: how Asana routes a field product question from Slack to an agent**

Claude powers any agentic work at Asana that generates documents or runs complex tasks, according to Anthropic's article of September 29, 2026 on Asana's human-agent teams. That article gives three examples: answering product questions from a Slack channel, briefing executives on at-risk renewals, and planning engineering cycles with Command, Asana's product for managing large engineering teams. The first example runs as follows.

**Starting point.** As Asana launches features, sellers and customer success staff ask about them in a shared Slack channel. Before Asana's agents (called AI teammates) arrived, identical questions appeared again and again, and subject-matter experts were @-mentioned every time. Chief Product Officer Arnab Bose said a searchable knowledge base wasn't a practical fix, since the answers are nuanced and they change.

**Steps today.**

1. A field employee posts the question in Slack, which remains the simplest place to ask.
2. An Asana app in the channel converts the question into an Asana task.
3. An agent picks up the task.
4. Where approved guidance exists, the agent answers and includes source links.
5. Where no approved answer exists and the question points to a gap in the product, the agent creates a task in the product team's intake project and adds it to the backlog.
6. Where one question keeps recurring and the agent keeps posting the same record, the agent opens a task asking the enablement team to update the training material and documentation.

**Effects.** The enablement team gains time for strategic, higher-priority work. The questions themselves also carry information: a cluster of them on one topic around a new product tells enablement to address that topic with extra training or information.